Before a report goes out, a publishing editor at a research firm checks the credit line under every table and finds two valuation tables with nothing beneath them. The report template in the initiating-coverage skill, from the equity-research plugin in Anthropic's anthropics/financial-services repository, supplies wording for both. Under the trading comparables table, which compares the company with peers, it reads:

```
Source: FactSet, company filings, [Firm Name] estimates.
```

Under the precedent transactions table, which lists past acquisitions, it reads:

```
Source: Capital IQ, company filings, [Firm Name] estimates.
```

The two lines differ only in the data provider named first: FactSet for the comparables and Capital IQ for the deals. Both then credit company filings and the firm's own estimates. The editor replaces `[Firm Name]` with the name of her firm in each line.